**One command from a terminal**

Hana is the only engineer at a small design studio. A prototype workspace is still sending spans to the studio's telemetry destination, which uses an `include` list, and she wants it to stop without writing a program.

A single curl call to the Claude API's Remove a Telemetry Destination Workspace endpoint does it. She sets `DESTINATION_ID` to the destination's `tdst_...` ID, `WORKSPACE_ID` to the prototype's `wrkspc_...` ID, and `ANTHROPIC_API_KEY` to her key:

```bash
curl https://api.anthropic.com/v1/organizations/telemetry_destinations/$DESTINATION_ID/workspaces/$WORKSPACE_ID \
    -X DELETE \
    -H 'anthropic-version: 2026-10-21' \
    -H "Authorization: Bearer $ANTHROPIC_API_KEY"
```

The key travels as a bearer token in the `Authorization` header. Since her destination uses `include`, the prototype's spans stop going there; under `exclude` the same command would start them. A 200 response carries `type: "telemetry_destination_workspace_deleted"`, and a 404 means the workspace wasn't on the list.